Picture a nightly job that summarizes the day's product reviews with the Claude API, sending identical instructions each time, with nobody waiting on the results. It can consume fewer of a Claude Max, Ultra, or Team plan's included credits in three ways. Selecting a model that fits the summarizing task is one. The repeated instructions are a case for prompt caching. And since no immediate response is required, the job can run at 50 percent less cost through the Message Batches API.